Kwame is the only lawyer at a startup adding peer-to-peer payments and small loans through a partner bank. He wants the launch review to go beyond ordinary software questions and raise money-related rules.

The launch-review skill in Anthropic's product-legal plugin (claude-for-legal repository) includes a financial / fintech overlay, a list of sector regimes that Claude is told to surface before calibrating severity. It names:

- GLBA (NPI, Safeguards Rule, Reg P)
- state money transmission licensing (MTLs across about 50 states plus DC)
- CFPB UDAAP and state UDAP
- bank-partner sponsorship requirements and "true lender" exposure
- Reg E / Reg Z where applicable
- FINRA if brokerage

The skill tells Claude to ask the overlay question alongside the base-framework question for each affected category, because its 8-category framework is enterprise-SaaS-shaped. Two entries are conditional: Reg E / Reg Z where they apply, and FINRA if the product involves brokerage.